Amina works rotating shifts as a nurse and plans her breaks around prayer. She follows the times of one particular mosque and worries that a lookup tool might give her a computed figure while she assumes that the mosque itself set it.

The Masjidbox plugin for Claude addresses this doubt in its marketplace listing, which describes two ways of arriving at a time. When the masjid (mosque) publishes its own times, the plugin takes them from the masjid. When the masjid publishes none, the times are calculated with that masjid's method. According to the listing, every answer says which of the two was used.

For Amina, this means reading the whole answer along with the time itself. The answer tells her whether the time came from her mosque or was calculated with its method.